**`list_prompts` in a Python MCP client**

The `list_prompts` method of a Python Model Context Protocol (MCP) client returns the prompts available on the connected MCP server. It is an async method that takes no arguments beyond `self`. The body awaits the session's own `list_prompts()` call and hands back the `prompts` field of the result, annotated as `list[types.Prompt]`.

```python
async def list_prompts(self) -> list[types.Prompt]:
    result = await self.session().list_prompts()
    return result.prompts
```

Callers receive the list itself rather than the whole result object.